Claude for PowerPoint knows which slide and which object the user has selected. A targeted edit therefore takes two steps: select the content, then give an instruction. On a regulatory slide with four subsections, a user selected only the compliance and data governance section and asked Claude to condense it into one line that captures the key point. Claude rewrote that section in one line and left the other three sections untouched.